**We're writing a script that fetches lots of Plugin versions. I assumed each Plugins API endpoint has its own request allowance, so other reads won't slow it down. Right?**

No, the allowance is pooled. Get Plugin Version (`GET /v1/organizations/plugins/{plugin_id}/versions/{version}`) is limited to 300 requests per minute, and every Plugins API `GET` request and validation request draws on those same 300. The limit belongs to the organization in which the key was created. When a key has no organization of its own, the limit is the parent organization's. Plan your script so that its version lookups plus your other Plugins API reads and validations stay within 300 per minute. The Plugins API is available only to Claude Enterprise organizations without HIPAA readiness enabled.